Dmitri, a data analyst at a nonprofit, is tidying up old access groups in its Anthropic organization. He wants to see how long ago each one was set up and when it last changed, and he needs the date format so his parser handles it.

The Anthropic Terraform provider, in public beta, offers the `anthropic_beta_rbac_groups` data source, a block that reads RBAC (role-based access control) Groups into a read-only `items` list. Two attributes on each entry carry the dates. `created_at` gives when the RBAC Group was created, and `updated_at` gives when it was last updated.

Both are of type String, not Number, and both hold RFC 3339 timestamps, a standard text format for date and time. Dmitri parses them as RFC 3339, using `created_at` for a group's age and `updated_at` for its latest change.